Having the server evaluate each tool call is something you switch on in the Claude Managed Agents beta API, where no toolset does so by default. The scope can be a full agent or MCP toolset (through `default_config`), a single tool (through an entry in `configs`), or a custom tool (through its definition). In each place, `permission_policy` gets the value `{"type": "auto"}`. This Python snippet applies it to `bash` only:

```python
tools = [
    {
        "type": "agent_toolset_20260401",
        "configs": [
            {"name": "bash", "permission_policy": {"type": "auto"}},
        ],
    },
]
```